# Decision guide: stay on Claude Opus 5.5 or move to Claude Opus 5.6

Claude Opus 5.5 came out on September 22, 2026, and Anthropic now lists it as a legacy model, with the status "Active (legacy)". It can still be called. Claude Opus 5.6 has taken over as the current Opus model, and Anthropic suggests that developers consider migrating to it.

**How long can an application stay?** Retirement of Claude Opus 5.5 will come no sooner than September 22, 2027, one year after release. That date is the earliest possible retirement rather than a fixed shutdown day.

**What stays the same after a move?** The two models share these headline specifications:

| | Claude Opus 5.5 | Claude Opus 5.6 |
| :-- | :-- | :-- |
| Context window | 1M tokens | 1M tokens |
| Max output, synchronous Messages API | 128K tokens | 128K tokens |
| Input / output price per million tokens | $4 / $20 | $4 / $20 |
| Thinking | Adaptive, always on | Adaptive, always on |
| Default effort on the Claude API | `medium` | `medium` |
| Reliable knowledge cutoff | June 2026 | October 2026 |

Adaptive thinking means that the model decides how much to think, and effort is the parameter that steers it.

**What differs in the table?** Only the last row does. The reliable knowledge cutoff is the date through which a model's knowledge is most extensive and reliable. For Claude Opus 5.5, that date and the training data cutoff are both June 2026, so Claude Opus 5.6 extends reliable knowledge by four months.

**Choosing.** For a new project that needs an Opus model, begin with Claude Opus 5.6, since the base price is identical and it is the current model. For an existing Claude Opus 5.5 integration, keep it running while the migration is planned, and treat September 22, 2027 as the earliest date it could go away.